**What happens when Claude Desktop disables user-added marketplaces**

Turning user-added plugin marketplaces off in Claude Desktop's managed configuration makes the app hand a marketplace allowlist to the Claude Code sessions it launches, as part of their parent settings. This needs Claude Desktop 2.16120.0 or later to send the list and Claude Code v2.1.282 or later to accept it. The list is honored only if the winning managed source hasn't set one already. The key carrying it is `strictKnownMarketplaces`.